**What does install_count mean over a whole month?**

*We're building a rollout report and I want to know how many people picked up our plugin last month. Can I trust the range number, or is it summed?*

You can use it directly. The `install_count` field returned by the Claude API's beta Get Plugin Usage endpoint (`GET /v1/organizations/analytics/plugins`) counts distinct users who installed the plugin. With the `date` parameter it covers that single day. With `starting_date` (and optionally `ending_date`, which is exclusive), the endpoint switches to date-range mode and recomputes the figure as an exact distinct count over the window; per-day values are never summed to produce it. Note that it measures users rather than install events, and that its type is number or null, so your report code should allow for a null.